To show a label beside each workflow link in her team's internal agent console, Mei downloads every instruction file and parses its header just to find out what the workflow is called. With hundreds of links, she wants to skip the downloads.

If those links are skill URIs under SEP-2640, the Model Context Protocol (MCP) Skills Extension (created 2026-04-23, status Final), the name is already in the address. A skill is a directory with a `SKILL.md` whose YAML frontmatter declares a `name`. In `skill://<skill-path>/SKILL.md`, the final segment of `<skill-path>` MUST equal that `name`. This mirrors the Agent Skills rule that `name` matches the parent directory name.

For `skill://acme/billing/refunds/SKILL.md`, the name is `refunds`, recoverable from the URI alone without reading frontmatter. The rule binds server authors too: a skill declaring `name: refunds` cannot be served under a path ending in a different segment.